The review instructions in REVIEW.md of anthropics/anthropic-sdk-ruby cover code comments in the Anthropic SDK for Ruby. A reviewer reports a comment as Important in two cases: when it restates the code, or when it runs past three lines on a symbol that is not public. The three-line limit is stated only for non-public symbols.